An idle session on a self-hosted Claude Managed Agents environment (beta) doesn't pick up new memories from its store, even on an SDK worker that has just pushed the agent's edits. That push happens immediately at idle and carries changed files upward only, with no downloads and no deletions. Absent more tool calls, the session then stays unsynced until the final sync. Two-way traffic, with store changes written to disk and agent changes sent up, is what a regular sync by the worker does after a tool call.